`refusal` shows up on `assistant` messages in two forms, as a field and as a content part type, and Claude's OpenAI SDK compatibility layer ignores both. The `audio` field on an `assistant` message is ignored too. What the layer fully supports in an assistant message's `content` is a string or an array of `text` parts.